**HIPAA enablement and existing files in Claude Enterprise**

Enabling HIPAA on a Claude Enterprise organization may leave some files unavailable afterward. Before the change, members should be asked to save any files they need from three places: chats, Cowork tasks, and Claude Code cloud sessions. The timing matters because the change can't be reversed from organization settings once it is made.